Lukas listed only two tools in his TypeScript agent's settings, yet his source file came back modified. He suspects a bug, because neither tool is the one for editing:

```typescript
options: {
  allowedTools: ["Read", "Glob"],
  permissionMode: "acceptEdits"
}
```

The Claude Agent SDK is working as designed. The `allowedTools` option, spelled `allowed_tools` in Python, pre-approves the tools it names. It does not take the remaining tools away, and the agent can still call them, subject to the permission mode. His mode is `acceptEdits`, which auto-approves file changes, so the edit went through.

A different option restricts the agent. To limit its built-in tools to a specific set, Lukas passes that set as `tools`. For an agent meant only to inspect code, the set to pass is `Read`, `Glob` and `Grep`, which supports read-only analysis.